The memo template of the ip-legal infringement-triage skill, in Anthropic's claude-for-legal repository, is the same for all modes. It opens with the work-product header taken from `## Outputs` in `~/.claude/plugins/config/claude-for-legal/ip-legal/CLAUDE.md`, followed by a title that names the right at issue and ends in "(NOT A FINDING)". The triage result is GREEN, YELLOW or RED with one sentence of reasoning.

```markdown
[WORK-PRODUCT HEADER]

# Infringement Triage — [Trademark | Copyright | Patent | Trade Secret] (NOT A FINDING)
```